# Line by Line: The `drop_block` Request on the Claude Messages API

This request measures how many thinking blocks a harness loses under preserved thinking, the check (on Claude Fable 5.2, Claude Mythos 5.2 and other supporting models) that a replayed `thinking` block still follows the conversation that produced it.

```http
POST /v1/messages
anthropic-beta: thinking-binding-controls-2026-08-01

{"model": "<the target model>", "max_tokens": 4096,
 "thinking": {"type": "adaptive", "block_binding": {"prefix_mismatch_behavior": "drop_block"}},
 "system": ..., "tools": [...],
 "messages": [ ...the full history with thinking blocks replayed verbatim... ]}
```

**`anthropic-beta`.** The controls are in beta, and every request in the test slice carries this header.

**`max_tokens`.** This value is outside the compared prefix and can be capped. The same freedom covers `stream` (off), `tool_choice` (`none`), `temperature` (1) and removing `top_p` and `top_k`.

**`thinking.type`.** Use `adaptive`. A captured request that had `enabled`, `between_tools` or `disabled` is rewritten to it, and one with no `thinking` configuration receives `{"type": "adaptive"}`. Neither change alters the verdict. For Claude Fable 5.2, a request lacking the key already runs adaptive.

**`block_binding`.** The object belongs inside `thinking`, not at the top level of the body. Its field is spelled exactly `prefix_mismatch_behavior` and accepts two values: `"drop_block"`, which loses the reasoning after the edit point, and `"error"`, which fails the request.

**`system` and `tools`.** Copy them from the capture untouched, because they are part of what the API compares.

**`messages`.** Send the whole history, with each thinking block exactly as it was returned. Tidying or shortening this array would change the conversation being tested.